In-app Entra ID sign-in is an authentication approach for Claude Desktop on 3P (third-party) with Microsoft Foundry. Users sign in with their Microsoft Entra ID account inside the app, through a device code, the system browser, or the OS identity broker. Three configuration keys control it: `inferenceFoundryTenantId`, `inferenceFoundryClientId` and `inferenceFoundryAuthFlow`. It gives per-user identity, which makes it the approach to use for a broad rollout that needs each user identified.